A platform engineer schedules a job that asks for today's integration numbers every evening, and it fails each time. He also notices that a figure he saved on Monday no longer matches what he gets for that same day on Thursday.

Both symptoms are expected from the Claude API's Get Connector Usage endpoint, `GET /v1/organizations/analytics/connectors`, which serves Claude Enterprise organizations through an API key with the `read:analytics` scope. Its data is typically available with a 1-day lag, and the lag varies by query. When a date is too recent, the error names the latest available day, so his job can request that day instead.

Numbers may also be revised by a few percent over the following days. That explains the Monday mismatch, and it means he should fetch recent days again later rather than treat the first result as final.